People sending messages are served ahead of timed agent jobs when all self-hosted Claude Managed Agents servers are busy. The scheduled deployment's run isn't dropped: it starts after waiting no more than 30 minutes. A frequent schedule loses repetitions, however, because multiple due times inside the wait collapse into one run. Operators who see these delays regularly have two remedies, which are adding another server and increasing the value of `scheduler.max_concurrent_turns`.